**Briefing: Limits and Reversibility in Domain for Anything by WeInc**

Anyone about to redirect a domain with the Domain for Anything by WeInc plugin for Claude will want to know what the plugin declines to do, what survives the change and whether the change can be undone.

**What is declined.** WeInc calls the plugin "safe by design" and gives two grounds for the phrase. First, certain destinations are refused: shortened links, downloads, non-https addresses and fake sign-in pages. Second, nothing is bought in the chat.

**What can be asked.** A user can put two questions to Claude through the plugin. "Is this domain free?" concerns a name that the user is interested in, and because no purchase happens in the chat, asking it buys nothing. "Is my domain working?" concerns a domain that the user already has.

**What survives the change.** WeInc states that email on the domain goes on working once the domain has been pointed at a destination. For an old domain being moved to a new site, the plugin keeps every path, which is the portion of a web address after the domain name.

**What can be undone.** The user may change the destination of a domain whenever they like, and may disconnect the domain at any time. A domain pointed at a Notion page, for instance, can later be pointed at a booking page or disconnected altogether.